**Where do I approve the new sites after a Claude Science plugin update?**

It depends on your Claude plan.

On Pro, Max, and Ultra plans, use claude.ai or the Claude desktop app and go to claude.ai/science or **Settings > Capabilities**. Select **Review** on the notice about new resources, then **Allow sites** (the button may read **Allow site**).

On Team and Enterprise plans, an Owner does this from **Organization settings > Claude Science** or **Organization settings > Capabilities**, with the same **Review** and **Allow sites** or **Allow site** steps.

Either way, the button allows all the new sites listed. Until that happens, anything using a new site may not work.